To see what an eval variant changed and why, click its row in the Summary table of the full report viewer that comes with the claude-api skill. Any row other than the baseline opens a drawer meant to hold both the diff and the rationale. If nothing appears inside, look in that variant's files, because the cause is absent `change.md` / `change.patch`.